**Where should the numbers come from when I estimate what caching or a model change could save on the Claude API? I remember some figures from a while back.**

Leave the remembered figures aside, since per-model numbers change with each model release. A lever's savings ceiling combines two inputs. One is your own spend broken into components, measured where you have data and estimated where you don't. The other is the set of measured expectations that Anthropic quantifies on its Cost Optimization page. Fetch that page and take any per-model figure from the fetched copy. If the fetch fails, carry the ceiling as a relative bucket such as largest, medium or small, with no specific figure attached.